Where a request runs determines whether Claude Opus 5.6 can serve it in fast mode. Both versions of Claude Models on Google Cloud, the Anthropic managed one and the Google managed one, offer fast mode for this model. Confirm availability for your own setup ahead of a switch from Claude Opus 4.6, Claude Opus 5 or Claude Opus 5.5. If fast mode is unavailable for the request, Claude Opus 5.6 returns an error when it receives `speed: "fast"`.